**Q: Hunting for a Foundry-specific Anthropic package for Python. Which one do I pip install?**

You don't need a separate one. Anthropic's client SDKs support Microsoft Foundry through either a platform-specific package or a client class, depending on the language, and in Python the Foundry support comes with the main `anthropic` package. Install or upgrade it like this:

```bash
pip install -U "anthropic"
```

A second library is needed if you authenticate to Claude in Microsoft Foundry with Microsoft Entra ID. In that case, add the Azure Identity library as well:

```bash
pip install azure-identity
```

Other languages differ. TypeScript, for example, uses a dedicated package, `@anthropic-ai/foundry-sdk`.